A freelance translator had a harmless request to Claude blocked, and he found the explanation he received hard to follow. So far he has only complained about it in a group chat with colleagues, where nobody can change anything.

The better route is to email Anthropic directly. Anthropic encourages Claude users to send any feedback they have about its safety measures, which include detection models that flag potentially harmful content, safety filters on prompts, and enhanced safety filters.

Both of his complaints belong in that email. Anthropic asks for feedback on the measures themselves and on how they are explained to users. It acknowledges that the features are not failsafe and can produce false positives or false negatives, and it says that user feedback plays a key role in helping it improve these safety systems.